**Decision Guide: Sending Fewer Input Tokens to the Claude API**

Shrinking the input to a Claude API call comes down to three approaches: trim it, defer it, or make access to it efficient. Find where the tokens come from, then pick the matching technique.

**The prompt holds material the task never uses.** Trim it by removing those parts.

**Requests carry large images.** Resize each image to the resolution the task needs. A larger image costs more tokens and takes longer to process.

**Tool definitions are long.** Defer them with tool search. Tools marked `defer_loading` stay out of the prompt until the model's search loads the ones it needs. This tends to pay off once tool definitions run past about 10,000 tokens. Keeping context out of the prompt until the model needs it is called progressive disclosure.

**The system prompt holds instructions that only some tasks need.** Move those parts behind a skill. Skills apply progressive disclosure to instructions, loading only when a task calls for them.

**The task draws on a long document.** Give the model a narrower way in: a tool that returns the pages or fields the task needs. The rest of the document stays out of the context.

**The data is a table.** Mount the CSV into the code execution tool. The model queries it in a sandbox, and only the code and its output reach the context.

All three approaches carry the same risk, which is an extra call or more tokens later in the task. Run an eval that measures both latency and accuracy before and after the change, and let the result decide which input shape to keep.